Because the buyer is the one who sends a draft supplier email, each draft is always printed complete in the reply, between its delimiters. Tables are left out, as the comparison page already holds the table. The rest is brief prose covering the recommended bid, the tradeoff, the requirements still open and the question about the next step. If the buyer asks something about the bids, the reply carries the full answer. Claude for Manufacturing's supplier-quote-request skill sets these rules for its bid comparison reply.